Pasting a sample request from the Claude Opus 5.6 migration guide into a project brings along a low output limit. One of its Python samples for `claude-opus-5-6`, for instance, passes `max_tokens=4096` to `client.messages.create`. After copying, a developer should go back to that number and reconsider it for the project. The Messages API field to look at is `max_tokens`, spelled `maxTokens` in Java and PHP and `MaxTokens` in C# and Go.